A secondhand bookshop's developer lets an agent describe an entire estate-sale haul by spreading the books across many background helpers. The owner asks what keeps a big haul from becoming a big bill.

The answer in Claude Managed Agents (beta) is a session budget. The agent uses dynamic workflows, turned on with `multiagent: {"type": "multiagent_20261001", "workflows": {"type": "enabled"}}`, meaning it writes a program that runs many agents in phases. Every one of those agents uses tokens, so token use rises with a run, and a budget should be set on the session whenever workflows are on.

The unit deserves care: the budget's amount is in cents. An amount of "500" is $5, not $500. The `system` prompt helps as well, by reserving runs for large hauls. If the owner asks to keep the agent cheap, `workflows: {"type": "disabled"}` turns runs off.